Reading requests in the expected schema, replying in the verdict schema, checking that each request carries a valid signature, and coping with the feature's operational semantics are the jobs of an AI security server. A developer builds this server to integrate with Inference hooks, the Claude Enterprise feature that holds prompts and tool calls by default until an allow or deny verdict comes back. Signature handling includes secret rotation: the cutover to a new signing secret is immediate, yet requests signed with the previous secret can still arrive briefly afterward.